"The typical wait" in the `/claude-api latency-optimize` workflow means the median: the middle request of a Claude application, with half faster and half slower. It is the assumed measure, and it comes with a second assumption, that there is no target to hit. Both hold unless the user has spoken of slow outliers, a deadline or a target. The workflow states these defaults as assumptions.